**Auto mode says "gave no verdict (the conversation is too long for the check)". These classifier errors are always temporary, so I just keep sending messages until it works, right?**

Not for this category. When a Claude Code auto mode `gave no verdict` denial names `(the conversation is too long for the check)`, every new message meets the same denial until the conversation gets shorter. Shorten it by running this at the Claude Code prompt:

```text
/compact
```

It's also worth checking auto-compact, the feature that lets Claude Code compact the conversation without being asked. If you switched auto-compact off at some point, switch it on again so Claude Code handles the compaction itself the next time the conversation grows too long.